A telehealth visit recorded as a FHIR Encounter takes the class code `VR` (virtual), a hospital admission takes `IMP` (inpatient encounter), an outpatient visit `AMB` (ambulatory), and an emergency department visit `EMER` (emergency). These are common codes for Encounter.class. The encounter's status must be one of nine values: `planned`, `arrived`, `triaged`, `in-progress`, `onleave`, `finished`, `cancelled`, `entered-in-error` or `unknown`. Both sets are listed in the fhir-developer-skill of Anthropic's Claude for Healthcare plugin, in anthropics/healthcare.